Claude Opus 4.8 has no fixed default verbosity. It estimates how complex a task is and sizes its response to match that estimate. In practice, a simple lookup usually gets a shorter answer, while an open-ended analysis gets a much longer one. If your product relies on a particular output style or amount of text, you might have to tune your prompts for Claude Opus 4.8.